**Q: I'm pretty new to all this. Our HubSpot newsletters seem to be doing worse lately, with fewer clicks and more people opting out, and I don't know where to start. Can the HubSpot Skills - Automations.app plugin for Claude help figure out why?**

The plugin includes a skill for this called `hubspot-email-performance`. Within HubSpot Skills - Automations.app, which is listed in the Claude marketplace, it diagnoses HubSpot marketing email. Four things are in its scope: delivery, clicks, unsubscribes, and downstream conversion. The falling clicks and rising opt-outs you describe correspond to the clicks and unsubscribes on that list, and the skill also looks at delivery and at conversion downstream of the email.